**Calling an API path that has no SDK method**

The team behind a podcast transcription tool needs to reach a Claude API path that is undocumented, so the Anthropic TypeScript SDK offers no typed method for it. Their stopgap is a separate raw HTTP call with its own home-made retry loop, kept beside the SDK client.

The existing client can make this request. Its types cover the documented API, but it also exposes one method per HTTP verb, including `client.get` and `client.post`. Each takes a path plus an object that can hold `body` and `query`:

```typescript
await client.post("/some/path", {
  body: { some_prop: "foo" },
  query: { some_query_arg: "bar" }
});
```

Here `/some/path` and the field names are placeholders for the real ones. Options set on the client, retries for example, apply to these requests too. That lets the team delete the retry loop and configure the behavior in one place.